Servers located in Canada and prices stated in Canadian dollars (CAD) are the two traits that one Claude marketplace listing gives for its app hosting. The service described there is Nimbus Land, available as a plugin for Claude, so the listed country of its servers and the currency of its pricing are both Canadian.